**Q: An internal runbook tells us to give every production app the Claude admin role "so nothing breaks." Is that necessary?**

Not for ordinary application work. On Claude Models on Google Cloud (Anthropic managed), `roles/claude.user` (display name Claude User) includes all of `roles/claude.viewer` plus every other permission on workspace resources. That covers the usual operations:

- Sending messages: `messages.create`
- Counting tokens: `messages.countTokens`
- Creating message batches: `messageBatches.create`
- Uploading files: `files.create`

`environments.processWork` belongs to Claude User as well. The only permissions that `roles/claude.admin` adds are those checked on your Anthropic organization, such as `usageAnalytics.list`. An app that stays within workspace resources runs fine with `roles/claude.user` granted on the Google Cloud project.